Leftover files from one customer's job keep turning up in the next on the shared virtual machine behind a survey-charting tool. The developer wrote a wipe script and also patches the machine's language runtimes by hand.

A cloud environment in Claude Managed Agents (beta) removes both chores. An environment sets where an agent's tools and code run, and in the cloud kind Anthropic runs that sandbox. Every session receives a fresh Linux container of its own on Anthropic-managed infrastructure, with common languages, databases and utilities already installed. The developer operates nothing. Two choices remain in her hands, and both are made on the environment: the network rules, and any extra packages to install, such as the plotting library the charts depend on. Each charting job then runs as a session in its own isolated container.